For a line item over $10M, the sample materiality limits are $500K and 5%. Items of $1M to $10M are given $100K and 10%, while items under $1M are given $50K and 15%. Such limits mark the point at which a variance counts as material and needs investigating. The three tiers are examples only, labeled "adjust for your organization", and they come from the financial-statements skill in the finance plugin of Anthropic's anthropics/knowledge-work-plugins repository.